**Backspace in Claude Code wipes out a whole word in my Windows terminal. Is my keyboard broken?**

Probably not. On Windows, Claude Code by default reads the `0x08` byte (also written `^H`) as Ctrl+Backspace, unless `TERM_PROGRAM` is `mintty` or `TERM` is `cygwin`. On macOS and Linux it reads the same byte as plain Backspace. The environment variable `CLAUDE_CODE_BS_AS_CTRL_BACKSPACE` replaces that platform default: `0` means plain Backspace and `1` means Ctrl+Backspace. For a Windows terminal where Backspace deletes a whole word, set it to `0` before launching, as in this PowerShell example:

```powershell
$env:CLAUDE_CODE_BS_AS_CTRL_BACKSPACE = "0"
claude
```